**If we block `--mcp-config` in Claude Code across the company, won't that break the VS Code extension? We also have people launching it from Xcode.**

The VS Code extension keeps working. The managed setting `disableSideloadFlags` (Claude Code v2.1.193 or later) rejects `--mcp-config` along with `--plugin-dir`, `--plugin-url`, and `--agents`. However, Claude Code still accepts a `--mcp-config` when every server in it is an in-process `type: "sdk"` entry.

Xcode needs an extra step from you. To let an app like Xcode start Claude Code while `disableSideloadFlags` is on, list that app's MCP server in `allowedMcpConfigFlagServers`. That key is also managed-only, so it has to go in the settings your organization deploys rather than in a developer's user or project file.